**Q: MCP servers just serve tools, right?**

Tools are only one of three things. The Model Context Protocol (MCP) defines three core primitives: tools, resources, and prompts. An MCP server exposes them, and an MCP client consumes them, and together they connect Claude to external services. A document management server shows how they differ. Its tools might read and edit documents. Its resources expose read-only data. Its prompts supply pre-crafted instructions for a common workflow such as formatting a document. When planning an MCP server, think about all three primitives rather than treating everything as a tool.